**Q: I tagged @claude on a pull request and expected a string of replies. Instead there's one comment that keeps changing. Is something broken?**

Nothing is broken. Claude Code Action, the GitHub action published as `anthropics/claude-code-action`, configures Claude to update a single comment instead of posting new ones. The reason is to avoid cluttering pull request and issue discussions. Progress updates and final results all appear in that one comment, and checkboxes inside it show how far the task has come. To follow a run, watch that comment: the checkboxes update as Claude completes tasks, and the final result is written into the same place.